**I give Claude Duet small, precise tasks one by one because that seemed safest. Why am I still doing so much coordinating?**

Single tasks leave the coordination with you. A task is usually one step toward something larger, so when the proactive agent Claude Duet gets only that step, you remain the person who launches the next one and ties the follow-up work together.

Tell it the big-picture goal instead. Once Claude Duet knows what success looks like, it can help plan the steps, spot problems early, or adjust when circumstances shift. Asking for a webinar invite covers one item, for example, while asking for help reaching 200 webinar sign-ups by May 6 gives it a target to plan around.